A saved position should never point past activities that were not yet written to storage. An integration reading the Activity Feed of the Claude Compliance API meets that requirement through ordering. It requests `GET /v1/compliance/activities?after_id={cursor}&limit=100`, or drops `after_id` if the stored cursor is null. It then stores `page.data` and copies `page.last_id` into the cursor, skipping the copy when `last_id` comes back null. Requests continue until `has_more` is false, and only then is the cursor persisted. This sequence is the production backfill loop.